Having practiced splitting up one small email with Claude, a graduate student named Olu wonders how the same thinking holds up on something bigger, such as the workshop he hopes to organize. Claude Academy's AI Fluency Framework Foundations course takes that step in the lesson after "A closer look at Delegation." Delegation is the competency of deciding what to do yourself, what to do with AI and what to let AI handle. In that next lesson, learners select a multi-step project that interests them, define their vision for it, break it down into tasks and create a delegation plan that strategically divides the work between them and AI. The project then continues through the rest of the course as practice for applying all the AI Fluency competencies, so Olu should pick one he is willing to keep working on.